So that an `org:admin` token goes only to the Claude API host, a user of Anthropic's `ant` CLI handles both the environment and the stored profile. When `ANTHROPIC_BASE_URL` points at a proxy or gateway, the login gets `--base-url https://api.anthropic.com` and each later command on the profile is prefixed with `env -u ANTHROPIC_BASE_URL`. A profile that existed before still holds the base URL from its first login, which this command corrects after logging in:

```sh
ant profile set base_url https://api.anthropic.com --profile admin
```